# How Claude's todo list appears in a Claude Agent SDK session

The task-tracking tools are built-in Claude Code tools (`TaskCreate`, `TaskGet`, `TaskUpdate`, `TaskList` and `TodoWrite`) that let Claude keep a written todo list. From Claude Code v2.1.268, a Claude Agent SDK session has them by default on Claude Opus 4.7, Claude Sonnet 4.6, Claude Haiku 4.5 and earlier models, and on other models only after opting in. In a session that has them, Claude records its tasks and updates each item's status as the work proceeds. Every change reaches the message stream as a structured tool call, which an application can write to a log or turn into its own progress display.

**What earns a todo.** With the tools present, Claude creates todos for most multi-step work. Typical triggers are a task that needs three or more distinct actions, a list of several items supplied by the user, a longer operation that benefits from progress tracking, and a direct request to organize work as todos. A very short or single-step request may produce none.

**The states of a todo.** Each item follows a predictable lifecycle:

1. Claude identifies a task and adds it as `pending`.
2. When work on it starts, the status becomes `in_progress`.
3. After the task finishes successfully, Claude marks it completed.
4. An item that is no longer needed is removed by a `TaskUpdate` call that sets `status: "deleted"`.

**Where to look.** Todo activity arrives as `tool_use` blocks inside assistant messages. The task system messages have a similar name and a different job: `SDKTaskNotificationMessage` in TypeScript, `TaskNotificationMessage` in Python and the others in that group report background tasks such as backgrounded commands and subagents.